**Connectors in Claude Cowork**

Connectors let Claude Cowork work directly with the systems a person uses, which makes Cowork more powerful. To set them up, go to Customize → Connectors in Cowork. Permissions and access remain under the user's control. Connecting tools is one of the setup steps for HR workflows such as interview debrief synthesis, where scorecards become a brief for the hiring panel.